`example-mcp` passes and `localhost:8080` fails as a server name on Claude Sonnet 5.6, and the colon is the reason. Short names limited to ASCII letters, digits, underscores and hyphens are safe, while an unsupported character, excessive length or an empty value brings a 400 error that states the limits. To check doubtful names, list those servers in a request to the model. These rules apply to servers named through the MCP connector.